**I copied our S3 layout over to Google Cloud Storage for Safety Case replies. Same key, right?**

Not quite. In Enterprise Frontier Safeguards (beta), you can answer a Safety Case by writing a response file to the bucket that holds your Safety Cases, and the location differs by provider.

Amazon S3:

```
review-responses/<case_id>.json
```

Google Cloud Storage, for a bucket set up with the Terraform file from the Claude Console:

```
<organization ID>/review-responses/<case_id>.json
```

The Google Cloud Storage path starts with your organization ID, which the S3 path doesn't have. Location is only part of it: the file must also meet the rules for a valid response file, because only a valid file counts as a response. Check it against those rules.